**The RAG recipe in the Claude Platform cookbook**

The RAG recipe is a Claude Platform cookbook entry with a detailed set of recipes for doing RAG (retrieval-augmented generation) with embeddings, and its coverage includes vector databases. It is located at https://platform.claude.com/cookbook/third-party-pinecone-rag-using-pinecone. Claude Platform's embeddings guide points to it after a brief Voyage AI quickstart that searches six documents, so it is the place to go for fuller treatment of RAG.